When more than one agent or conversation depends on the same know-how, for instance a security review procedure or a data analysis method, the question is where that knowledge should live. A subagent (a specialized assistant with its own context window and tool permissions) is purpose-built for a specific workflow. A Skill (a folder of instructions, scripts and resources that Claude loads as needed) is portable and reusable. For that reason, Anthropic's March 5, 2026 guide "Skills explained" says shared expertise belongs in a Skill rather than inside each subagent.